A brand protection manager at a footwear label finds a seller using a lookalike logo, and on the same morning learns that a product video has been pulled after a copyright complaint. The `ip-legal` plugin in Anthropic's claude-for-legal repository has a separate skill for each problem.

For the logo, the cease-desist skill drafts a cease-and-desist letter, or triages one that has come in, and routes it through the practice's approval matrix, the record of who approves sending each letter type, before sending. It does not send anything itself; it waits for the approver.

For the video, the takedown skill covers three DMCA documents: a notice, a response to a takedown that was received, and a counter-notice.

```
/ip-legal:cease-desist [context]
/ip-legal:takedown [context]
```

Both produce drafts for attorney review.